**Adding many teammates to Claude without emailing each one**

When a group of colleagues needs access to a Claude Team or Enterprise organization, sending separate email invitations is not the only route. One shared link can bring them all in directly. Control of that link sits with Admins and higher roles, who can generate it, copy it, disable it or regenerate it. Claude calls this the organization's invite link, and it is unavailable to organizations that use SSO.